**Q: Some of our people never file their PIAs in the shared outputs folder. I assume the privacy-legal policy sweep just misses those?**

Yes, it misses them. The `policy-monitor` skill, from the privacy-legal plugin in Anthropic's claude-for-legal repository, does not enforce that outputs are saved. If the team isn't saving PIAs (privacy impact assessments) to the configured folder, the sweep won't find them. The skill's other mode, direct query, works without saved outputs. You describe a proposed practice and it is compared with the current privacy policy:

```
/privacy-legal:policy-monitor "We want to start using behavioral data to personalize onboarding emails"
```